**What does Claude's report look like after it checks a paper's statistics against the data?**

Claude Academy's example of verifying statistics from raw data in Claude.ai shows the format. Claude's summary opens with a count of the claims checked and sorts them into three groups. For a sample paper on sleep deprivation in mice, it reported 31 statistical claims checked: 22 verified correctly, 3 minor discrepancies, and 6 requiring attention. The critical issues follow, with most setting out what the manuscript says, what the data show, and why it matters. A sample size mismatch, for instance, comes with the note that it affects the statistical power and validity of all control group comparisons. The summary ends by pointing to an Excel audit workbook that documents every check.